**Q: My whole prompt is "update the inventory". Shouldn't Claude Opus 5.5 work out the rest from the screen?**

You'll get better results from the computer use tool by saying more. Claude Opus 5.5 (Claude API, `computer_toolset_20260801`) performs better when the task is well defined and each step has an explicit instruction. For your case, that could mean naming the file to open, the column to edit, the values to enter and how to save.

If the inventory update is something you repeat, or it involves the same UI interactions each time, add examples as well. Take screenshots and tool calls from runs that succeeded and include them in the prompt.